Forty-three trillion backlinks (links to a site from other sites) make up the largest figure on one Claude marketplace listing, which writes the number as "43T". Beside it stand 28.6 billion keywords ("28.6B"), 808 million domain profiles ("808M") and 142 geo databases. These four totals are the listing's own claim about the data that a user can reach through the Semrush plugin for Claude.